**Silent renewal and a matching audience for bootstrap sign-in**

For Claude Desktop to renew its sign-in silently between launches, it needs a refresh token, which comes from requesting `offline_access`. The request must also yield an access token whose `aud` the bootstrap server (the HTTPS endpoint serving configuration) accepts, since that token is the bearer. Microsoft Entra ID puts the client ID in `aud` for `openid offline_access CLIENT_ID/.default`. An Okta custom authorization server uses its own audience for `openid offline_access YOUR_API_SCOPE`. Generic OIDC takes `openid offline_access` with the API's resource scope added. These are the scope choices of the separate identity provider (PKCE) mode.